**The Human Resources plugin for Claude Cowork**

The Human Resources plugin adds support for people operations to Claude Cowork. Its scope covers recruiting, onboarding, performance reviews, compensation analysis and policy guidance. Recruiting skills such as `/recruiting-pipeline` come with it, which makes it a useful starting point for work like turning interviewer scorecards into a debrief brief. Where an admin manages plugins, it may not be available to a user yet.